Picture a teammate publishing an update to a custom Agent Skill while your deployed agent is serving traffic through the Claude Messages API. If the agent's Skill entry in `container` names a specific version, nothing changes for it. If the entry tracks the newest version, the agent switches to the update right away, and any member of the workspace can cause that. Pin in production and track the newest version in development. Tracking is what you get from `"version": "latest"`, and equally from leaving `version` out.